**Making the case to expand a Claude Code pilot**

*We piloted Claude Code with one squad through our Claude Console organization. Leadership wants evidence before rolling it out wider. Anecdotes won't cut it, so what can I bring?*

Pull numbers from the Claude Code Analytics API. It returns daily sessions, lines of code added and removed, commits, pull requests, tool acceptance and rejection counts, and estimated cost per model. Those metrics support three kinds of management reporting: executive dashboards showing Claude Code's impact on development velocity, concrete ROI figures for justifying and expanding internal adoption, and exports for comparing Claude Code with other AI coding tools such as Copilot and Cursor. You need Admin API credentials, and usage from subscription sign-ins (Pro, Max, Team, Enterprise) is not included.